You.com Agent Skills, a plugin in claude.com's Claude plugin marketplace, offers guided integrations for eight targets. They are the Vercel AI SDK, the Claude Agent SDK, the OpenAI Agents SDK, crewAI, LangChain, Microsoft Teams.ai, the direct REST API, and the bash CLI. The plugin's skills themselves cover web search, research with citations, and content extraction.